Oskar, a wedding photographer, signed up for a paid Claude plan on his Android phone during a busy season, so the charge runs through the phone's app store. He now wants to subscribe to Claude directly instead and goes looking for a way to change over midway through his term.

Moving from an App Store subscription (iOS or Android) to a direct Claude subscription takes two steps. First, Oskar cancels the App Store subscription. Second, once his current subscription term ends, he resubscribes, this time directly. The same process applies to someone who subscribed on an iPhone.

If a discount is part of his motivation, two limits apply. App Store subscribers are unable to use Claude promotions at this time, and promotions are generally only available to first-time paid plan users. As a past paid subscriber, Oskar may see "This promotion is not available for your account."